**My agent got "credits_required". Can I just wait and retry?**

*I assumed any rate-limit rejection in the TypeScript Agent SDK was something to back off from, but this one came with an error code.*

This rejection needs action from the user. When an `SDKRateLimitEvent` (`type: "rate_limit_event"`) has `rate_limit_info.errorCode` equal to `"credits_required"`, it comes from a claude.ai subscription whose included usage is exhausted. The session cannot continue until the user buys usage credits, so tell them that. The code requires Claude Code v2.1.181 or later, and it is absent on rate-limit events of any other kind.

```typescript
if (
  message.type === "rate_limit_event" &&
  message.rate_limit_info.errorCode === "credits_required"
) {
  console.log("Included usage is exhausted. Buy usage credits to continue.");
}
```